**Worked example: asking Claude to phone you with /call Me**

Suppose a user has added /call Me, a plugin from the Claude marketplace, and has the /call-me app, which the plugin needs. The user hands Claude a task, plans to leave the desk, and ends the prompt with "phone me if something comes up".

That phrase is one of the cues for `call-me`, an item included in the plugin. The description of `call-me` says to use it when the user says things like "call me", "ring me", "phone me if something comes up" or "text my phone". Its job is to call or text the user's actual phone, whether iPhone or Android, and to handle the replies that arrive from the /call-me app.

The plugin's four hooks, each of which runs at a named event, line up with moments in this session:

1. When the session starts, `SessionStart` runs.
2. When the user submits the prompt containing the request, `UserPromptSubmit` runs.
3. When Claude finishes responding, `Stop` runs.
4. When the session ends, `SessionEnd` runs.

If Claude needs the user while they are away, it calls or texts the phone. The user answers by speaking or by typing, and that answer comes back into the session.